A developer making a sheet music practice app asks Claude where each bar line sits on a photographed page. He uploads raw phone photos, lets the platform shrink them, and then struggles to work out what the returned positions refer to.

The most reliable approach on the Claude API is to resize before sending. He computes the size Claude would choose: the largest aspect-preserving size within the model's long-edge and visual-token limits (2576 px and 4784 tokens for Claude 4.7 and later models, 1568 px and 1568 tokens for all others). Tokens are `ceil(width / 28) * ceil(height / 28)`.

An image sent at that size is not resized again, so Claude's coordinates apply to it as they are. Scaling is needed only to mark the original photo, using `x * original_width / resized_width` and the equivalent for y.